**What a plugin author is responsible for in MCP authentication**

An author shipping a Claude Code plugin with an MCP (Model Context Protocol) server should pick OAuth first if the service supports it. Tokens belong in environment variables, each one listed in the README, and setup instructions should come with examples. Credentials never go into a commit, connections are limited to HTTPS and WSS, and authentication gets thorough testing. These seven points form the "For Plugin Developers" list in the Best Practices Summary of plugin-dev's authentication reference.